A product engineer at a young startup has been asked to email heads of sales he has never met, and his draft reads like a feature list in long, careful sentences. He needs to know how a first message to that reader should feel.

The Brand Voice plugin from Tribe AI, made for Claude Cowork, calibrates this in the cold outreach email example of before-after-examples.md, which uses a fictional B2B SaaS company. Energy is set high, meaning active language, short sentences and urgency. Formality is medium, described as professional but conversational. Technical depth is low, so the email covers outcomes and impact rather than feature descriptions. Its vocabulary includes "buying signals" and "pipeline," terms noted as industry-specific but accessible to a VP of Sales. Following that pattern, the engineer would shorten his sentences and swap the feature list for results.